A buyer at an outdoor-gear retailer asks what an automated agent would actually write to a vendor after ordering from them. For StockPilot, the inventory agent in Anthropic's cwc-workshops repository, the notify-templates skill fixes the text of the supplier email:

```
Subject: PO {{po_id}} — {{qty}} × {{sku}}

Hi {{supplier_name}},

Please confirm PO {{po_id}} for {{qty}} units of {{sku}} ({{product_name}}) at ${{unit_price}}/unit.
Requested delivery: {{requested_date}}. {{expedite_note}}

Thanks,
StockPilot
```

The subject line carries the purchase order (PO) identifier, the quantity and the SKU. In the body, the supplier is greeted by name and asked to confirm the order's quantity, SKU, product name and unit price. A requested delivery date follows, then a slot for an expedite note, and the signature is "StockPilot". The skill treats notifications as template fills, so it tells Claude to fill these placeholders from data it already has.